**Q: Programmatic access to our organization's Claude usage data for audits: does it exist?**

Yes, for Enterprise organizations. Anthropic introduced the Compliance API on August 20, 2025, alongside premium seats with Claude Code for business plans. The Compliance API gives compliance teams real-time programmatic access to Claude usage data and customer content. Anthropic presented it as a route to better observability, auditing and governance, and as an alternative to relying on manual exports and periodic reviews. At the time of the announcement, Anthropic directed organizations that wanted to learn more about the Compliance API to contact its sales team.